A misread request, a newly added bug, or a solution more complicated than necessary are all easier to spot early if you stay involved in the work. These three errors are ones that Claude Code, the agentic coding tool from Anthropic, may commit, since it isn't perfect. Keeping yourself in the loop as it edits files and runs commands is the way to notice them soon.